**The `Skipped sources` line in `/status`**

`Skipped sources` is a line in the output of Claude Code's `/status` command, added in version 2.1.243. It lists managed settings sources that are present but not applied because a higher-precedence managed source is active. One example of a source that can appear there is `managed-settings.json`.